After a reorganization, Diego's platform team adopts a new naming scheme, and he would like the machine identity `ci-deploy-bot` to follow it. He drafts an update request that carries a new name.

In the Claude API, a service account (a named non-human identity in an organization) keeps its name: `name` cannot be changed. The Update Service Account endpoint, `POST /v1/organizations/service_accounts/{service_account_id}`, has exactly two mutable fields, `description` and `organization_role`.

What Diego can do is record the new ownership in the description, which holds up to 2000 characters:

```json
{"description": "Owned by the platform team; deploys the billing service"}
```

He could also replace the org-level role with `"admin"` or `"developer"`. The request needs an OAuth access token with the `org:admin` scope, and it works only if the account has not been archived.